The policy-diff skill, part of the regulatory-legal plugin in Anthropic's claude-for-legal repository, states why Claude must flag anything a user excludes when a regulation is compared against policies. In the skill's words, "A compliance artifact built on an undisclosed scope exclusion looks like concealment in discovery." It describes the flag as the difference between "we scoped the review" and "we hid the problem."